Some content reaches Claude without an organization's AI security server ever ruling on it as a file, even where upload screening is turned on. The screening feature, file checks in Inference hooks (beta for Claude Enterprise), applies to only some claude.ai uploads, and deliberate circumvention by a member is possible. A security team should therefore not treat it as a hard boundary, and should assume that an upload type missing from Anthropic's list of covered uploads may go unchecked.